Before trusting an assistant with grid-checking scripts, a crossword publisher's developer wants a small trial. Does it need separate prompts to write code, run it and check the result?

The Claude Managed Agents (beta) quickstart shows one message covering all three. Its `claude-opus-5-6` agent, given the prebuilt toolset `agent_toolset_20260401`, receives a single `user.message`: "Create a Python script that generates the first 20 Fibonacci numbers and saves them to fibonacci.txt". The agent writes the script, runs it in the sandbox and verifies that the output file was created. A Python SDK loop that prints agent text and tool names from the session's event stream shows output similar to this:

```text
I'll create a Python script that generates the first 20 Fibonacci numbers and saves them to a file.
[Using tool: write]
[Using tool: bash]
The script ran successfully. Let me verify the output file.
[Using tool: bash]
fibonacci.txt contains the first 20 Fibonacci numbers (0 through 4181).

Agent finished.
```

The tool uses are `write`, `bash` and `bash` again, mixed with the agent's text.